Credentials for calling Claude on the `bedrock-runtime` endpoint of Amazon Bedrock can be set up in two ways. The AWS configure command sets them, or the AWS dashboard provides them under **Command line or programmatic access**. The AWS CLI installed for this setup should be at version `2.13.23` or later. To check that the credentials function before sending any request to Claude, run this STS command:

```bash
aws sts get-caller-identity
```